**If I switch off Bring Your Own Storage in Zoom, do my recordings vanish from S3 too? I assume the files stay and I can just re-add the bucket later.**

The files do stay, but re-adding the bucket won't bring everything back. BYOS (Bring Your Own Storage) is the Zoom Video SDK feature that writes cloud recordings directly to your Amazon S3 bucket, while Zoom keeps the recording metadata. According to the BYOS guide in the partner-built Zoom plugin of Anthropic's knowledge-work-plugins repository, toggling BYOS off or deleting a storage location removes that metadata from the Recordings page and leaves the S3 files unaffected. The guide warns that both actions delete the metadata permanently. Adding the same storage location again won't restore playback in the Zoom portal.